Time with Anthropic's Applied AI team, in the form of virtual office hours, is one of four benefits that Anthropic listed in a changelog entry on October 6, 2026. The other three concern the Claude Team plan, credit for the Claude API, and offers from partners. Members of Claude Startups are the ones who can get these office hours under the expansion.